**Questions a product owner asks before launching on Claude Fable 5.2**

*Our organization has legacy zero data retention. Does that cover this model?*
Only with Anthropic's express authorization. Claude Fable 5.2 (`claude-fable-5-2`) requires 30-day data retention. It isn't available under legacy zero data retention, also called Legacy ZDR, unless Anthropic has expressly authorized that.

*What can the product do when a classifier refuses a request?*
The application can handle the refusal with a fallback, which means retrying the request on a different Claude model. Deciding in advance which model receives the retry lets the team build and test that path before launch.

*We want an "edit message" button on old turns of a chat. Does that affect anything?*
It does. Preserved thinking applies when building with Claude Fable 5.2, and under it, editing earlier turns of a conversation invalidates thinking blocks, the parts of a response that hold the model's thinking. Engineers should design the button knowing that a rewritten history has this consequence.

*Can we pay for quicker responses?*
Yes, through fast mode. For Messages API requests, fast mode makes Claude Fable 5.2 produce output faster, and the price is a premium one. For context, the model's comparative latency within the current lineup is rated Moderate, and actual latency depends on prompt length, output length, and thinking effort.

*How long will the model be around?*
Claude Fable 5.2 was released on November 9, 2026, and its retirement is set for no sooner than November 9, 2027.